An IT technician at a design agency keeps a spreadsheet of staff, and she wants a script that looks up one person's membership in one Workspace. Before writing it, she needs to know which columns the script must read.

For the Claude API's Get Workspace Member endpoint, the answer is two values. Both are path parameters, meaning that they are placed inside the URL itself, and both are strings:

- `workspace_id` is the ID of the Workspace.
- `user_id` is the ID of the User.

They slot into `GET /v1/organizations/workspaces/{workspace_id}/members/{user_id}`. Since the endpoint identifies the person by user ID, her spreadsheet needs a column holding values like `user_01WxYzAbCdEfGhJkMnPqRsTu`, along with a Workspace ID such as `wrkspc_01AbCdEfGhJkLmNpQrStUvWx`.